A backend developer's Claude Code plugin walks through a long code audit, reading many files in turn. In ordinary use it finishes, but its test case keeps logging run errors and scoring low partway through the job.

The likely place to look is the pair of limits that `claude plugin eval` (Claude Code v2.1.269 or later) puts on each case. `max_turns` caps the number of turns, with a default of `10` and a ceiling of 200. `timeout_seconds` caps wall-clock time per run, with a default of `300` and a ceiling of 3600.

Reaching the turn cap is recorded as a run error and usually lowers the score, so she should set `max_turns` generously in the case's `prompt.md`:

```markdown
---
max_turns: 60
timeout_seconds: 900
---
Audit the payment module for unhandled errors.
```